**"I only sent the header, so why did I get a 400?"**

A developer adds the preserved-thinking header to a Claude request, leaves the `drop_block`/`error` field unset, and still sees a 400 after editing an earlier turn. The likely reason is default enforcement of the check that ties thinking blocks to their conversation history. Default enforcement covers Claude Fable 5.2, Claude Mythos 5.2, the 5.6 models, and Claude Mythos 5.1 on the Claude API, Vertex and Foundry. In other cases an unset field can let the same edit pass with neither an error nor any removed block.